Clinical Trial Forecast, a skill in Anthropic's anthropics/life-sciences repository, keeps four topics brief in its reports. They are powering at the expected effect (when conditional power is about 0.99), Monte Carlo error, the two-seed check and implementation housekeeping. Its style guide gives each of them one sentence or a line in a table. None of them becomes a subsection of its own unless it actually moves the estimate.